**Our designers track work in Asana, engineering lives in Jira, and one holdout swears by ClickUp. Which of these does Anthropic's design plugin cover for tickets?**

Asana and Jira are covered by included servers, while ClickUp is listed as another option. In the design plugin of Anthropic's knowledge-work-plugins repository, these tools fall under `~~project tracker`, the placeholder that plugin files use for whichever tracker the user connects. The included MCP servers for that category are Linear, Asana and Atlassian (Jira/Confluence). Shortcut and ClickUp are the two other options that the plugin names, and any MCP server in the project tracker category works.